**Besides picking a cheaper model, how do I spend less on Claude usage credits?**

Usage credits are the pay-as-you-go funds that take over once a paid Claude plan (Pro, Max or Ultra) uses up an included limit. Four habits help keep that bill low:

- Use included usage first. If your plan has a session limit, schedule intensive work around its five-hour windows.
- Open a fresh conversation for each new topic so the context window stays small.
- Put documents you refer to often into project knowledge instead of uploading them again.
- Set a conservative monthly spending cap at the start, then adjust it as you learn what you need.